An operations lead at a corporate finance department has to tell his team what changed in the tools they use every day: the desktop app, spreadsheets and slides. Anthropic's announcement of February 5, 2026, made alongside Claude Opus 4.6, covered three products, two updated and one new. Cowork, a way of using Claude in the desktop app, was updated to deliver more polished outputs on the first pass, such as financial models and presentations. Claude in Excel became better at long-running tasks, with Anthropic saying Claude Opus 4.6 stays focused and accurate as financial models grow more complex. The new product was Claude in PowerPoint, released as a research preview in beta for natively building and iterating on decks. Anthropic's stated aim was to put these capabilities where analysts spend most of their time.